When a Cowork scheduled task runs in the cloud, or a user starts a cloud Cowork session from claude.ai web or mobile, a Claude Enterprise organization finds it on the Compliance API's remote session endpoints with `product_surface` set to `cowork_remote`. A project's conversation and its threads in the new projects experience (beta coverage) show up on the same endpoints as `claude_projects`. Sessions begun in Slack with Claude Tag, also covered in beta, carry `claude_tag`.